The customer-escalation skill belongs to the customer-support plugin in Anthropic's GitHub repository anthropics/knowledge-work-plugins. It packages a support issue into a structured escalation brief addressed to engineering, product, or leadership. To produce that brief, the skill gathers context about the issue, structures the steps for reproducing it, assesses its business impact, and identifies the right escalation target.